# Timeline: an expired certificate on a Claude span endpoint

This scenario follows a *destination*, the OTLP/HTTP endpoint to which the Claude API sends OpenTelemetry spans, through a weekend in which its TLS certificate expires.

**Friday 22:00.** The certificate lapses and deliveries begin to fail. A TLS failure is one of the conditions that the API retries later, along with timeouts, connection failures, DNS failures, invalid addresses, and `408`, `429` or `5xx` responses. The retries are limited in number, and failures outside that list get none.

**Friday 22:05.** In the Claude Console, the **Delivery** column reads **Failing**, which means that the last delivery failed. Hovering over it shows the error. Nobody is looking at the page, but the organization's admins can get an email when a destination's deliveries keep failing.

**Saturday 22:00.** All deliveries have now failed for 24 hours, so the API disables the destination, an event that admins can also be emailed about. From this point the API drops the destination's spans. The only other trigger for an automatic disable is a `3xx` redirect from the endpoint.

**Monday 09:00.** An engineer renews the certificate. The destination is still disabled, so an admin opens its Console page, confirms the repair with **Send test**, and clicks **Enable**.

**Monday 09:01.** Export resumes within about a minute. The column still shows **Failing** with the old TLS error, which can happen until the next delivery.

**Monday 09:10.** A new request produces spans, the delivery succeeds, and the column changes to **Healthy**. The spans that were dropped between Saturday night and Monday morning are not sent.